**Why a logged Claude Code response can stop short**

A Messages API response that Claude Code places directly inside a telemetry event is limited in size: anything past the content limit, 60 KB by default, is dropped, and extended-thinking content is redacted. This is inline mode, selected with `OTEL_LOG_RAW_API_BODIES=1`. The serialized JSON, covering the id, content blocks, usage and stop reason, arrives in the `body` attribute of the `claude_code.api_response_body` event. To tell whether it was shortened, look for `body_truncated` set to `"true"`. File mode events and untruncated inline events omit that attribute.